# Reference card: eight Voyage AI embedding models by task

Developers who need embeddings alongside Claude pick a third-party provider, since Anthropic does not offer an embedding model. Voyage AI by MongoDB is one such provider, and comparing several vendors against the use case is advisable. An embedding turns content into numbers whose closeness reflects semantic similarity.

| The task | Recommended Voyage AI model |
| --- | --- |
| General purpose, quality comes first | `voyage-4-large` |
| General purpose, latency and cost come first | `voyage-4-lite` |
| General purpose, balanced performance | `voyage-4` |
| Legal work | `voyage-law-2` |
| Finance-related work | `voyage-finance-2` |
| Code retrieval and agentic coding | `voyage-code-4` |
| Retrieval at chunk level and document level | `voyage-context-4` |
| Text, images and video | `voyage-multimodal-3.5` |

**Reading the table**

The first three rows trade off along one axis: best quality at one end, lowest latency and cost at the other, and `voyage-4` balancing the two. The next three are selected by subject matter. The last two are selected by the granularity of retrieval or by the media involved.

**Sample matches**

- A search over earnings commentary is a finance-related task, which points to `voyage-finance-2`.
- A coding agent that looks up functions in a repository fits `voyage-code-4`.
- A catalog that mixes descriptions, photos and product clips needs `voyage-multimodal-3.5`.
- A general help-center search where cost is the main constraint suits `voyage-4-lite`.

**What is behind the models**

Embedding models resemble generative models in depending on powerful neural networks, which here capture and compress semantic context. Voyage AI attributes its quality to researchers who optimize every part of the embedding process, including architecture, data collection, loss functions and optimizer selection.